**Q: I'm new to Claude, and someone on my team mentioned a way to make Opus 4.8 respond faster. Is that a real feature, and how much faster is it?**

It is real, and Anthropic calls it fast mode. In a changelog entry dated May 28, 2026 and labeled Beta, Anthropic announced that fast mode supports Claude Opus 4.8 and runs the model at 2.5 times its normal speed.

Two conditions applied at the time of that announcement. Fast mode for Claude Opus 4.8 was a research preview, and it was available only on the Claude API. Anthropic introduced both limits with the words "for now," so they describe the feature's status as of May 28, 2026.